The Claude 4 Invite Contest, a referral drawing for four months of the Max plan, accepted participants from three Claude plans only: Free, Pro and Max. Every participant also had to be at least 18 years old. Team plan users, Enterprise plan users and API users working through the Console were not eligible. A separate location requirement restricted the contest to existing users in specific countries and regions.